**My Next app joins a Zoom meeting through the Web Meeting SDK's Client View, but I still see my own navigation and layout instead of the meeting. Could the Zoom interface just be hidden behind my page?**

Yes, that can be the cause. The zoom-meeting-sdk-web-client-view skill in the partner-built Zoom plugin describes this overlay problem for single-page apps built with React or Next. After joining, you may see a blank or black area, or your app shell, because the Zoom UI can be rendering behind your app layout.

The fix concerns `#zmmtg-root`, the main meeting container that the SDK adds to the page automatically. Make sure that it occupies the viewport and that it sits above your app's other fixed elements.